# Runbook: urgent matters in the MCP project

Two kinds of issue in the Model Context Protocol (MCP) project carry an immediate response time instead of a count of business days: security issues and Code of Conduct violations.

## You found a vulnerability

Report it through a private advisory before anything else. The security escalation path is internal to maintainers and applies only after a report exists. From that point, the issue goes first to a Core Maintainer (project-wide technical leadership) and second to a Lead Maintainer (the founding role), and the response is immediate.

## You are a Maintainer and the vulnerability is being exploited

A Maintainer who learns of an actively exploited vulnerability or a severe incident is bound by the EU Cyber Resilience Act (CRA) escalation rule:

1. Notify a Core Maintainer or Lead Maintainer at once in `#security-disclosures` on Discord.
2. Keep working on the fix. The notification happens while the problem is being fixed, so it does not wait for a finished patch.
3. Leave contact with the Linux Foundation CRA steward to the Core Maintainer or Lead Maintainer you notified, who works with the steward.

## You saw a Code of Conduct violation

Take it to a Community Moderator, the role responsible for Code of Conduct enforcement and incident handling. A Core Maintainer is the second escalation. When a moderator is party to an incident, that moderator recuses and the incident goes directly to Core Maintainers.

## Summary

| Issue | First escalation | Second escalation | Response time |
| - | - | - | - |
| Security issue, after a private advisory | Core Maintainer | Lead Maintainer | Immediate |
| Code of Conduct violation | Community Moderator | Core Maintainer | Immediate |